Suppose your code continues a conversation that began under a different account and sends its history to Claude Sonnet 5.6, thinking blocks included. Those blocks carry the earlier reasoning. An answer comes back with no failure, yet one block went unused. One possible cause is the Claude API's good-standing rule, which lets the API drop another account's thinking block once that account is no longer in good standing. The same rule covers Claude Fable and Claude Mythos models, Claude Opus 5.6, 5.5, and 5, Claude Sonnet 5.5, and Claude Haiku 5.5.